**An agent needs one more tool on a later turn**

Partway through a cached task on the Claude API, an agent turns out to need a search tool that was not in its original list. Editing `tools` would invalidate the entire prompt cache. The definition can go into an appended `{"role": "system"}` message instead, provided three conditions hold: a model that supports mid-conversation system messages, the `inline-tools-2026-09-15` beta header, and a platform that accepts that header. Even then, a cache miss remains possible in some cases. The block that wraps the definition, and that also serves to change an existing tool's definition, is `tool_addition`.